# Lecture notes: who is allowed to edit the past?

The `messages` array sent to the Claude Messages API can come from two origins, and system messages inside it follow different editing rules in each. These notes assume a supporting model such as Claude Opus 5.6. A turn-scoped message is a system message with `clear_at: "next_user_message"` (beta header `mid-conversation-system-clear-at-2026-08-21`). It is cleared, meaning it stops rendering, once a later user message exists.

## History that Claude took part in

When you resend a conversation with the thinking blocks Claude returned, every message stays as sent, `clear_at` included.

- A cleared message may look disposable. Dropping it, changing when it clears, or regenerating it with a new timestamp or token count is still an edit. On models with preserved thinking, each later thinking block then fails the prefix check, and a 400 error can result.
- A lasting system message is revised by appending a newer one. Rewriting or deleting the original invalidates the prompt cache from that position and, on models with preserved thinking, the thinking blocks after it, again with a possible 400 error.
- Whether guidance lasts one turn is decided before it is first sent. If it does, make it turn-scoped and leave it in place.

## History that you author

Few-shot examples and transcripts from other systems are yours to shape. A turn-scoped message followed by an assistant turn and a user message never renders. Leave `clear_at` unset so the text renders on every request, or omit the message.

## A rule for both

A turn-scoped message, cleared or not, obeys the placement rules for system messages that carry content. A `user` message right after it returns a 400 error, so an `assistant` turn must intervene. In a tool loop, send a round's results in one user message and put reminders behind it.